**A pairing conversation about a Python chat loop and a nightly job**

Ines and Tomas maintain two Claude API callers: a live chat loop, and a job that tags the day's articles overnight. Tomas had told `/claude-api latency-optimize` that prompt caching wasn't working in the chat loop.

"It went through the loop before I answered anything," Tomas said.

"That's intended," Ines said. "Reading code, fetching docs and profiling don't wait on an open question. It names a default and starts. Spending is different, because that default is always 'nothing billed'. What did it look for?"

"Whether a cache breakpoint is set, which ours is. Then whether anything edits, trims or reorders earlier messages, `system` or `tools` between calls. It flagged these lines, which run before every call."

```python
messages = messages[-12:]   # drops older turns
random.shuffle(tools)       # changes tool order
```

"One trims the messages and the other reorders `tools`," Ines said. "Did it leave `system` off the list?"

"It checked, and nothing touches `system`. For the other two it offered `/claude-api preserved-thinking-migration`, once."

"That's the subcommand for code that modifies earlier turns. You would have reached the same offer by saying you suspected the loop of changing history, with no mention of caching. And if the loop had been clean, it would have told you so."

Tomas scrolled down. "I also asked about the overnight tagging job."

"Does anyone wait for those results?"

"No one reads them until morning."

"Then latency work is the wrong tool. That traffic belongs with Batch Processing and `/claude-api cost-optimize`."